A team with a TypeScript service and a Go service may need both to create persistent, cross-session storage for Claude Managed Agents. The object they create is a memory store (public beta), and each SDK spells the call in its own style. TypeScript code uses this form:

```typescript
client.beta.memoryStores.create({...})
```

Go code uses this one:

```go
client.Beta.MemoryStores.New(ctx, ...)
```

For comparison, Python writes the namespace in snake_case, as `client.beta.memory_stores.create`.